**Q: As a site coordinator, what would I have to record about a participant's other medications under a protocol drafted with Anthropic's clinical-trial-protocol skill?**

All concomitant medications, meaning medications taken alongside the study intervention, are documented at each visit with seven details: drug name, dose, route, frequency, indication, start date and stop date. Medication changes are documented in real time, and the medications are recorded in the eCRF (electronic case report form). The skill, found in the anthropics/healthcare repository on GitHub, places these requirements in protocol Section 6.6, Concomitant Therapy. It assigns the review to the investigator, who goes over the medications at each visit, assesses them for drug-drug interactions and checks for prohibited medications.